Five cloud platforms integrate with the Anthropic Python SDK, and four of them need a pip extra at install time. Microsoft Foundry needs none, as its support ships in the base `anthropic` package. For Claude Platform on AWS the extra is `anthropic[aws]`, and for Amazon Bedrock it is `anthropic[bedrock]`. Claude Models on Google Cloud takes `anthropic[google_cloud]` when Anthropic managed and `anthropic[vertex]` when Google managed.

```bash
# Microsoft Foundry
pip install anthropic
# Claude Platform on AWS
pip install "anthropic[aws]"
# Amazon Bedrock
pip install "anthropic[bedrock]"
# Claude Models on Google Cloud (Anthropic managed)
pip install "anthropic[google_cloud]"
# Claude Models on Google Cloud (Google managed)
pip install "anthropic[vertex]"
```